**Can my flagged-messages token fetch any message by ID?**

*I signed in with the `flagged_messages:read` scope on Claude Platform. Can I now pull up any `msg_` ID from our traffic?*

No. With the Safety Cases API (in beta, part of the Compliance API), an access token that has the `flagged_messages:read` scope can read a message only if one of your organization's Safety Cases lists it. A Safety Case is what Anthropic sends your organization to investigate and respond to, and it names its flagged messages in `transcripts`. Take the messages to read from there. Workspace isn't the limiting factor, since the token covers every workspace in its organization. Being listed is necessary but not always enough: an access token still can't read a listed message that was sent with a user profile.